**I changed a column spec for one reference table in the healthcare fraud-detection skill. I can reload it without downloading everything again, can't I?**

Yes, provided the files are already cached. `fetch-reference.js`, the script that loads reference data for the fraud-detection skill in Anthropic's anthropics/healthcare repository, takes a flag named `--ingest-only`. With it, the script skips the fetch and unzip steps and re-runs preprocess and ingest over the already-cached files.

Your situation is one the flag is meant for: it is intended for use when a `read_csv` option or a column spec changes. Both stages run again, so the preprocess step that turns a non-CSV source into a clean CSV is repeated along with the ingest into `reference.duckdb`.